# How to start a Claude Managed Agents coordinator session with mounted files

These steps use the Anthropic Python SDK and the Claude Managed Agents beta. They assume that `coordinator` is the object returned when you created a coordinator agent, meaning an agent that delegates work to a roster of specialists.

**1. Create an environment.** This configuration asks for a cloud environment with unrestricted networking.

```python
import os
import anthropic

client = anthropic.Anthropic()
BETAS = ["managed-agents-2026-04-01"]

env = client.beta.environments.create(
    name="proposal-meridian",
    config={"type": "anthropic_cloud", "networking": {"type": "unrestricted"}},
)
```

**2. Upload each file and record where it should appear.** The upload returns a file ID. A resource entry pairs that ID with a `mount_path`, the path at which agents read the file.

```python
resources = []

def mount(path, content):
    f = client.beta.files.upload(
        file=(os.path.basename(path), content.encode(), "text/plain")
    )
    resources.append({"type": "file", "file_id": f.id, "mount_path": path})

mount("/mnt/user-data/pricing_rules.md", "# Pricing Rules (internal)\n...")
```

**3. Open the session.** Identify the coordinator by both its ID and its version, then pass the environment ID and the `resources` list.

```python
session = client.beta.sessions.create(
    agent={"type": "agent", "id": coordinator.id, "version": coordinator.version},
    environment_id=env.id,
    resources=resources,
    title="Proposal: Meridian Health",
    betas=BETAS,
)
```

**4. Send the request.** Work begins when the session receives a `user.message` event, whose `content` is a list of blocks.

```python
client.beta.sessions.events.send(
    session.id,
    betas=BETAS,
    events=[{
        "type": "user.message",
        "content": [{"type": "text", "text": "Build a proposal for Meridian Health."}],
    }],
)
```

Finish all of the uploads in step 2 before step 3, because the `resources` list is supplied as an argument when the session is created.